**One helper in my code builds every file block as `{"type": ..., "source": {"type": "file", "file_id": ...}}`. Can it also produce the block for Claude's code execution tool?**

It can't without a special case. A file uploaded through the Claude Files API reaches the code execution tool through a `container_upload` content block, and that block has no `source` object. Its `file_id` is a top-level field, right next to `type`:

```json
{
  "type": "container_upload",
  "file_id": "file_011CNha8iCJcU1wXNR6q4V8w"
}
```

Your helper's nested shape is correct for `document` blocks (PDFs and text files) and `image` blocks, both of which wrap the ID in `source`. Add a branch that emits the flat form for `container_upload`. In all three blocks, the value of `file_id` is the `id` from the upload response.